Data generated in Anthropic's commercial products, for example Claude Enterprise or the Claude API, is not used to train Anthropic's models by default. An organization that would like its Claude Code sessions to contribute to service improvements, model training among them, has to make that choice voluntarily. The mechanism for giving this permission is the Development Partner Program, which is open only to eligible organizations and excludes zero data retention accounts.